**Troubleshooting Claude 3D Builds**

Claude 3D Builds is the artifact type for designing physical objects as 3D models.

**3D Builds isn't available or doesn't work on my device.** Confirm the plan first: the beta covers Pro, Max, and Ultra. On iPhone, iPad, and Safari, confirm that iOS or Safari is version 26.2 or later. Claude for iOS and Android are supported, but the web and Claude Desktop work best.

**Claude can't make a design.** Open Settings > Capabilities and switch on Cloud code execution and file creation, which the updated Settings layout labels Create and edit files.

**A design is slow or fails to open.** Large designs can do this, especially on phones.

**My file won't import.** An open design accepts a dragged STEP, STL, 3MF, or OBJ file. For a DXF or SVG file, or any of those four formats, attach it in a chat and say, "Open this in a 3D Builds artifact." Other computer-aided design (CAD) formats can't be opened, so export a STEP file from your CAD program first. The limit for STEP files is 400 MB, and large files are slow.

**The assembly steps are missing or don't match the model.** Build it is the view, present in every design, that shows the parts you need and can include files for making them. If no assembly steps appear, ask for them in the chat. Hand edits can leave the steps out of date, and clicking "Update" has Claude update them.

**The buttons aren't in my language.** Buttons and menus are in English. You can still chat with Claude in other languages.